A marketing agency keeps its client sites in Bitbucket Cloud, and Dele wants the company's runners to fetch that code with an SSH key.

In Claude Code self-hosted environments (public beta on Team and Enterprise plans), runners execute sessions inside your network. For Bitbucket Cloud over SSH, Dele updates the runner to v2.1.335 or later, then:

1. Adds `--git-ssh-rewrite ssh.bitbucket.org` to the runner command and removes any `--git-ssh-rewrite bitbucket.org`.
2. Allows egress to `ssh.bitbucket.org` on port 22 and adds its host key to the runner's `known_hosts` file.
3. Copies the settings of any `Host bitbucket.org` block in the SSH config, except `HostName bitbucket.org`, into a `Host ssh.bitbucket.org` block.

A runner that already passes `ssh.bitbucket.org` or `altssh.bitbucket.org` to `--git-ssh-rewrite`, without `bitbucket.org`, only needs the update. Its flag stays as it is.